**Q: First call in Zoom's device flow, and what comes back?**

The flow, meant for devices without browsers, opens with a POST to the device code endpoint using Basic client credentials, according to the Zoom plugin's zoom-oauth skill:

```bash
POST https://zoom.us/oauth/devicecode?client_id={CLIENT_ID}

Headers:
Authorization: Basic {Base64(ClientID:ClientSecret)}
```

Zoom answers with six fields:

```json
{
  "device_code": "DEVICE_CODE",
  "user_code": "abcd1234",
  "verification_uri": "https://zoom.us/oauth_device",
  "verification_uri_complete": "https://zoom.us/oauth/device/complete/{CODE}",
  "expires_in": 900,
  "interval": 5
}
```

An `expires_in` of 900 seconds gives the device code a life of 15 minutes. The `interval` of 5 is the number of seconds between polls for the token. The `user_code` and the two verification URIs are for the step in which the user authorizes the app.